**Q: Can you show me the safe way to start rendering other participants' video in the Zoom Video SDK for Windows?**

Do it inside the `onUserVideoStatusChanged` callback. Loop over the user list with `GetCount()` and `GetItem(i)`, and skip yourself by comparing against `getMyself()`. For each remaining user, fetch the raw data pipe with `GetVideoPipe()`, confirm that it exists, and check that `getVideoStatus().isOn` is true. Only then subscribe the canvas, the object through which the SDK renders video to your HWND. The Windows API reference in the partner-built Zoom plugin (`anthropics/knowledge-work-plugins`) gives this as the correct pattern:

```cpp
void onUserVideoStatusChanged(IZoomVideoSDKVideoHelper* helper, 
                               IVideoSDKVector<IZoomVideoSDKUser*>* userList) {
    IZoomVideoSDKUser* myself = sdk->getSessionInfo()->getMyself();
    
    for (int i = 0; i < userList->GetCount(); i++) {
        IZoomVideoSDKUser* user = userList->GetItem(i);
        if (user == myself) continue;  // Skip self
        
        // Check if video is actually on
        IZoomVideoSDKRawDataPipe* pipe = user->GetVideoPipe();
        if (pipe) {
            ZoomVideoSDKVideoStatus status = pipe->getVideoStatus();
            if (status.isOn) {
                // NOW it's safe to subscribe
                IZoomVideoSDKCanvas* canvas = user->GetVideoCanvas();
                canvas->subscribeWithView(hwnd, aspect, resolution);
            }
        }
    }
}
```